Because a Safety Notice, one of Anthropic's messages about your Safety Cases or organization, never changes, there's no update time to track. Notices in the beta Safety Cases API (Compliance API) lack both `updated_at` and `order_by`. A poller keeps the largest creation time it has seen, uses `id` to recognize repeated results, and asks for newer notices by creation time. The request is `GET /v1/compliance/review/notices` with `created_at[gte]` and `order=asc`.